**`messages` and `tools` in the request after a `view` call**

`messages` grows to three entries, and `tools` stays as it was, in the Claude Messages API request that answers a text editor `view` call. The order is the `user` prompt, the `assistant` turn with its `text` and `tool_use` blocks, then a `user` message with the `tool_result`. In the Python SDK, with the file text shortened:

```python
client = anthropic.Anthropic()

response = client.messages.create(
    model="claude-opus-5-6",
    max_tokens=1024,
    tools=[{"type": "text_editor_20250728", "name": "str_replace_based_edit_tool"}],
    messages=[
        {"role": "user", "content": "There's a syntax error in my primes.py file. Can you help me fix it?"},
        {"role": "assistant", "content": [
            {"type": "text", "text": "First, let me take a look at the file."},
            {"type": "tool_use", "id": "toolu_01AbCdEfGhIjKlMnOpQrStU",
             "name": "str_replace_based_edit_tool",
             "input": {"command": "view", "path": "primes.py"}},
        ]},
        {"role": "user", "content": [
            {"type": "tool_result", "tool_use_id": "toolu_01AbCdEfGhIjKlMnOpQrStU",
             "content": "1: def is_prime(n):\n..."},
        ]},
    ],
)
```